`left_click` and `screenshot` are two of the member tools in Claude's browser use toolset, alongside `navigate` and `read_page`. A member tool is one action within the toolset, which Claude calls and your application runs against its own browser. Declaring `browser_toolset_20260801` in a Messages API request makes 27 members available by default. A further four members are optional and become available only when you enable them.